Each order in a translation agency's portal gets its own Claude agent run. The order page should show the documents tied to that one run, and the developer has been parsing the agent's chat messages for file names to build the view.

Claude Managed Agents (beta) supports a file listing scoped to a session. In the Anthropic Java SDK, set `scopeId` to the session ID and add the beta value `managed-agents-2026-04-01`:

```java
import com.anthropic.models.beta.files.FileListParams;

var page = client.beta().files().list(FileListParams.builder()
    .scopeId(session.id())
    .addBeta("managed-agents-2026-04-01")
    .build());
for (var entry : page.autoPager()) {
    System.out.println(entry.id() + " " + entry.filename());
}
```

`FileListParams` belongs to `com.anthropic.models.beta.files`, and `page.autoPager()` is how the code iterates over the entries. The list also holds files that the portal mounted into the session, so source texts appear next to the translations.